**Am I right that Syracuse's digital chief cares as much about teaching students to use AI as about the apps the university builds on Claude?**

Yes. Anthropic's case study on Syracuse University says that for Jeff Rubin, the university's Senior Vice President and Chief Digital Officer, preparing students to work with AI is as important as any single product the university builds on it. Speaking of the decision to push forward with Claude, Rubin said, "AI is going to be a life skill." He also said, "AI isn't just a tool we hand our community, it's a skill we teach them to use well." The case study calls this view the original bet behind the rollout and says that, for Rubin, the momentum in adoption reinforces it.